**Q: I want to give someone in our Claude Enterprise org a $750 cap. Do I send 750 as a number?**

Send the string `"75000"`. Every monetary value in the Spend Limits API and the Usage and Cost Analytics API is a decimal string in minor currency units, such as cents, so a USD cap of $750 looks like this in the Python SDK:

```python
client = anthropic.Anthropic()

spend_limit = client.beta.organization.spend_limits.set(
    scope={"type": "user", "user_id": "user_01AbCdEfGh"}, amount="75000"
)
```

In USD, `"750"` would mean $7.50. The convention applies when reading too: a cost row's `cost.amount` is expressed in minor units of that same row's `cost.currency`, so check the currency before converting it for display. Setting a cap requires an Enterprise Admin API key with `write:spend_limits`.